**The plugin version `unknown` in Claude Code**

`unknown` is the version Claude Code assigns when neither a plugin's manifest nor its marketplace entry sets `version` and the plugin falls into one of two groups. The first is plugins with an `npm` source. The second is plugins in a local directory where neither the plugin directory nor its marketplace is a git repository. A repository that encloses the install path, such as a git-managed `~/.claude`, doesn't supply a version.